**My sizing spreadsheet for Claude task budgets only adds up `usage.output_tokens`. A colleague says the totals are too low. Who's right?**

Your colleague, if your agent uses tools. `usage.output_tokens` covers what Claude generates: text, thinking and tool calls. Sum it across every request in the agentic loop, then add the tokens of the tool results you append between requests, because a task budget counts those too.

Suppose a three-request loop generates 5,000, 4,000 and 6,000 tokens, and your client appends tool results of 2,800 and 1,200 tokens. Output alone gives 15,000, but the task's spend is 19,000. Take these measurements without `task_budget` set. Task budgets are a Messages API beta that needs the `task-budgets-2026-03-13` header and a supported model.